A bookkeeper at a small crypto fund wants to see which transactions her team has not yet annotated, and later the ones whose annotation mentions a particular word. She asks Claude Code, with the TRES Finance plugin installed, for a dashboard link.

The plugin's tres-ledger-link skill builds URLs for the Transactions tab of the TRES Finance ledger, and it filters by notes through the `commentContains` parameter. The value `1` keeps transactions that have notes, and `-1` keeps those with no notes. The value `0` means show all, so the parameter is left out in that case. Any text string searches the content of the notes.

Her first link looks like this:

```
https://<subdomain>.tres.finance/ledger?commentContains=-1
```

For the word search, the word replaces `-1`, URL-encoded so that any space becomes `%20`.